# Decision guide: root entry or `/core` entry of the TypeScript Agent SDK

The TypeScript Agent SDK can be imported from its package root, `@anthropic-ai/claude-agent-sdk`, or from `@anthropic-ai/claude-agent-sdk/core`. Four questions settle the choice.

**Do you bundle the SDK with your own dependencies?** If so, `/core` is the entry meant for you. It requires SDK v0.3.282 or later, and its types require TypeScript 5.0 or later.

**Does `/core` have what you call?** It exports these, with a later version needed for some:

| Export from `/core` | Version note |
| :- | :- |
| `query()`, `startup()`, `tool()`, `createSdkMcpServer()`, `resolveSettings()`, `matchDeniedModels()` (same as the root entry) | Only the `/core` minimum |
| Functions that rename, tag, archive and delete sessions | Only the `/core` minimum |
| `AbortError`, the runtime constants, every type | Only the `/core` minimum |
| `prewarm()` (alpha) | v0.3.314 or later |
| `getSessionInfo()` | v0.3.326 or later |
| Functions for session forks, Remote Control and usage stats (alpha) | v0.3.354 or later |

**Do you need something `/core` leaves out?** The `getSessionMessages()` function and the `InMemorySessionStore` class are two examples of excluded exports. An application that needs an excluded export uses the root entry instead.

**Can you take a little from each?** Not within one process. The root and `/core` are separate bundles, so loading both produces two copies of the SDK's classes and state. Choose one entry for the whole process. A bundled application that calls `getSessionMessages()` therefore imports `query()` from the root as well.